**The monitoring misread a harmless conversation. How do we answer?**

*I read the Transcript for our first Safety Case and the content isn't what the flag suggests. Is `no_violation` meant for this, or only for approved testing?*

It covers both. In Enterprise Frontier Safeguards (beta), two common outcomes of investigating a Safety Case are answered with `no_violation`.

Yours is a false positive: automated safety monitoring misread the intent or the content. There's nothing to fix, so you simply respond.

The other outcome is authorized work, for instance a penetration test that your red team ran under the Cyber Verification Program. In that situation, confirm it with the team that owns the work, then respond with `no_violation`. A response closes the Safety Case and can't be changed later.